**Profiling before tuning: where a Claude API application spends its time**

Latency work on an application that calls the Claude API begins with a profile. The developer reads the code that makes the API calls, along with any timing logs, to answer two questions: what do people actually wait for, and where does that time go? From the answers come two or three candidate changes that suit this code. Each candidate carries a note on what it puts at risk and what it would take to measure.

The profile matters because an idea can only help if it acts on the part of the wait that holds the time. A task's duration is approximately calls × time to first token, plus output tokens ÷ output speed, plus everything outside the model, such as tool execution, queues and rate-limit retries. If an agent spends most of its time running tools, then faster output leaves the largest part untouched, and changes aimed at time outside the model deserve attention first.

A profile also tests what the application claims to do already. When a team says that it streams and caches, the code or logs should bear that out before anyone searches for additional levers. For prompt caching, one such sign is a cache read count above zero.

None of this reading costs anything. Going through code and logs, building the profile, listing options and drafting diffs are all unbilled. Money is spent only when changes are timed, because timing means sending real requests to the Claude API. The `/claude-api latency-optimize` subcommand follows this order: run with nothing after it, it profiles first, describes the fitting changes, and then states the expected cost of timing them and asks for approval.